**Q: I run Claude Code's sandbox on Linux. Are sandboxed commands blocked from unix sockets, and does it matter whether I installed through npm or use the native build?**

Claude Code 2.1.92 (April 4, 2026) addressed this. In that release, the Linux sandbox began shipping its `apply-seccomp` helper in both the npm build and the native build. Including the helper restored unix-socket blocking for sandboxed commands.

So as of 2.1.92, the choice between the two installs made no difference to whether `apply-seccomp` was included, because both carried it. The change was specific to the Linux sandbox. If you depend on unix-socket blocking, run `claude --version` and make sure that the machine is on 2.1.92 or later.